Kofi, an infrastructure engineer at a video studio, is renaming several AWS IAM roles. Before he touches them, he wants to check which role is set as the execution identity of the team's agent on Amazon Bedrock.

The Get Agent (Amazon Bedrock) endpoint of the Claude API beta shows this. A call to `GET /anthropic/v1/agents/{agent_id}` returns the Managed Agents agent, and the example response includes an `execution_identity` object. There it is an AWS IAM role of type `aws_role`, given by a `role_arn`:

```json
"execution_identity": {
  "role_arn": "arn:aws:iam::111122223333:role/ExampleAgentRole",
  "type": "aws_role"
}
```

Kofi matches `role_arn` against his list of roles. The key and type differ from those of `created_by` in the same example: `created_by` describes the creator's role with `arn`, `role_id` and the type `role_actor`.